**`sandbox.filesystem.ask`**

`sandbox.filesystem.ask` is a Claude Code setting that was added in version 2.1.354. It holds paths that sandboxed commands, meaning commands running inside Claude Code's sandbox, can't open at first. Access to such a path is blocked until the user allows it on a prompt, so the decision is made by the person running Claude Code.